The Zoom Apps SDK (`@zoom/appssdk`), the JavaScript library for web apps in Zoom's embedded browser, includes these API groups among others. Context APIs return meeting, user and participant info. Meeting Actions share the app, invite participants and open URLs. Media Controls cover virtual backgrounds, camera listing and recording control. UI Controls expand the app and handle notifications and popout. Events let an app react to meeting state, participants, sharing and more. This grouping comes from the `zoom-apps-sdk` skill in the partner-built Zoom plugin.